**Can I count on a hook filter as a guardrail?**

*I want to gate `git push` in Claude Code using a hook with `"if": "Bash(git push *)"`. Oddly, it fired on `echo $(date)`. How precise is this filter?*

The Bash `if` filter on hooks is best-effort. A pattern that specifies more than the command name, as `Bash(git push *)` does, runs the hook anyway whenever the command contains `$()`, backticks, or `$VAR`. That explains your `echo $(date)` case. Separately, when Claude Code can't split the Bash input into subcommands, it runs your hook without applying the pattern.

Your script may therefore receive commands that have nothing to do with pushing. To actually enforce an allow or a deny, use Claude Code's permission system rather than a hook.